**The `ema_issuer` PUT request**

`ema_issuer` is the JSON field in which Claude delivers a trusted issuer URL during express admin setup for Enterprise Managed Auth (available on Claude Team and Enterprise plans). Claude sends it in a single `PUT` to the `ema_setup_endpoint` named in the token response, authenticated with the setup access token. It sends the request once and doesn't follow redirects. On success the server returns its tenant ID, if it uses one, as `aud_tenant`.

```http
PUT /ema/trusted-issuer HTTP/1.1
Host: auth.example.com
Authorization: Bearer setup-access-token
Content-Type: application/json

{"ema_issuer": "https://identity.anthropic.com/issuers/<issuer-id>"}

HTTP/1.1 200 OK
Content-Type: application/json

{"aud_tenant": "your-tenant-id"}
```